**"Enter a role ARN like…" in Claude Tag's Connect an AWS role dialog**

The following message in the **Connect an AWS role** dialog of Claude Tag means that the **Role ARN** field rejected what was typed:

"Enter a role ARN like `arn:aws:iam::123456789012:role/ClaudeTag`"

The most frequent cause is an ARN that belongs to the AWS GovCloud (US) or AWS China partition. Claude Tag can't connect roles from either of those partitions, so check which partition the IAM role lives in when this message shows up.